**The IRC's Claude-built dashboard as a planning tool**

The offline health dashboard that the International Rescue Committee (IRC) built with Claude Enterprise supports multi-month trend analysis, which follows health data across months instead of one month at a time. According to Anthropic's case study on the IRC, this analysis means the Burkina Faso health team can now anticipate surges and plan staffing, supplies and outreach accordingly. The case study's example of a surge is the February 2026 spike in respiratory infections, when the team caught more than 25,000 pneumonia cases in a single month.